An agent built with Claude Managed Agents can search the web as soon as it has its toolset, with no extra step to enable searching. A developer who looks for a way to cap the number of searches will not find `max_uses` there, and `citations` and `cache_control` are unavailable too. What can be adjusted is the set of domain lists and the `user_location`. Those settings go on the `web_search` entry of the agent toolset.